To learn whether you can bring a certificate authority (CA) or server certificate of your own to a Claude Enterprise MCP tunnel, check the availability of MCP tunnels. The answer for the tunnels is also the answer for the certificates, because identical availability applies to MCP tunnels and to the capability called your own certificates.